**`priority: 'now'` on `SDKUserMessage` (TypeScript Agent SDK)**

`priority: 'now'` behaves in two ways when a message is sent during a running turn. Combined with a `uuid` field and `origin: { kind: "human" }`, it makes Claude Code v2.1.286 or later move work that can continue to the background, and Claude reads the message in the same turn. That work covers shell commands, subagents and MCP tool calls, plus WebFetch and WebSearch calls on v2.1.287 or later. Otherwise Claude Code interrupts the turn and Claude reads the message next. Without that origin, `'now'` also interrupts the turn.

```typescript
import { randomUUID } from "node:crypto";

const message: SDKUserMessage = {
  type: "user",
  message: { role: "user", content: "Report your progress" },
  parent_tool_use_id: null,
  uuid: randomUUID(),
  priority: "now",
  origin: { kind: "human" },
};
```